**Q: Docker Compose, Claude Enterprise MCP tunnel. How do I see whether the client goes direct or via our proxy?**

Use the tunnel client's `doctor` command, which reports how the client connects to Anthropic. Change to the deployment directory and run:

```bash
docker compose exec tunnel-client /tunnel-client doctor --config /etc/tunnel-client/config.yaml
```

Look at the two `relay.anthropic.com` hostnames in the output. Each should have a `path` line that names your forward proxy and an `auth` line that starts with `OK`. The config path `/etc/tunnel-client/config.yaml` is the Docker Compose one, and Helm installs use a different path. If you are moving a running stack, keep the direct route to Anthropic open until this check passes.